An extra 4,500 or so input tokens appear in a request once Claude is given desktop control, before any screenshot has been returned. They pay for two things: the definitions of the member tools (the individual actions Claude can call) and the tool use system prompt. Claude Sonnet 5 sees about 4,590 tokens, while other supported models see about 4,520. This is the definition overhead of `computer_toolset_20260801`, Claude's computer use toolset, declared with its default members and billed under standard tool use pricing.